Moving money is ruled out in one sentence of a Claude marketplace security statement: "The connector cannot transfer money or initiate payments." The limit is stated even though `create_beneficiary` and `create_transfer_draft` are among the tools listed for the connector. The claim is made by the listing for Pliant, the corporate card and spend management platform, about the Pliant connector for Claude.